`has_attachment` is a field on Zoho Books invoices and expenses that says whether a file is attached. The month-end-prep skill in Anthropic's Small Business plugin tells Claude to read it first when checking receipts for documents above the attention threshold. A value of `true` is reported as "receipt on file (Zoho Books)". A value of `false` sends Claude to the folder scan and, after that, to asking the owner.